**QA here. How should I verify a change to a Claude Tag Bundle's instructions? I was going to continue an open session and also check the channel's settings.**

Both checks would mislead you. A session that is already running keeps the instructions that it started with, so an open session still has the old text after a successful Update Bundle call. Test with a session that starts after the change.

The Slack channel's settings won't show the change either. A Bundle's instructions never appear in a channel's or workspace's settings, even when you read what applies in a channel. To confirm the stored text, look at the Bundle object (`beta_claude_tag_bundle`), which holds the name, description and instructions. This behavior is for the Claude Tag API, a beta for Claude Enterprise organizations only.